**Setting up the SDK before detecting a guest's state**

Before checking whether a meeting participant has authorized a Zoom App, the Zoom plugin's guest mode example in Anthropic's `knowledge-work-plugins` repository prepares the Zoom Apps SDK. Four capabilities are listed in this setup step, along with version `'0.16'`, and the user's context is requested only afterward. The object comes from the `@zoom/appssdk` package, and the method that takes the settings is `zoomSdk.config`.

```javascript
import zoomSdk from '@zoom/appssdk';

await zoomSdk.config({
  capabilities: ['getUserContext', 'authorize', 'promptAuthorize', 'onAuthorized'],
  version: '0.16'
});

const user = await zoomSdk.getUserContext();
```